**The /plugin-dev:create-plugin command: purpose, configuration and principles**

The plugin-dev toolkit, published in the anthropics/claude-plugins-official GitHub repository, includes a guided workflow command named `/plugin-dev:create-plugin`. It takes a user from the first idea for a Claude Code plugin to a tested implementation. The work runs in a fixed order: understand requirements, design components, clarify details, implement following best practices, validate, and test.

The command is defined in `plugins/plugin-dev/commands/create-plugin.md`. Its frontmatter, the metadata block at the top of the file, reads:

```yaml
---
description: Guided end-to-end plugin creation workflow with component design, implementation, and validation
argument-hint: Optional plugin description
allowed-tools:
  [
    "Read",
    "Write",
    "Grep",
    "Glob",
    "Bash",
    "TodoWrite",
    "AskUserQuestion",
    "Skill",
    "Task",
  ]
---
```

A plugin description may be supplied as the argument but is not required. The body of the command reads it on the line `**Initial request:** $ARGUMENTS`.

Six core principles govern the workflow. The first concerns questions. Claude is told to find every ambiguity about the plugin's purpose, triggering, scope and components, to ask specific and concrete questions instead of assuming, and to hold off implementation until the user has answered.

The other five concern method. Claude is to load plugin-dev skills such as plugin-structure, hook-development and agent-development through the Skill tool when they are needed. It is to draw on three specialized agents for AI-assisted development: agent-creator, plugin-validator and skill-reviewer. It is to reuse patterns from plugin-dev's own implementation and to practice progressive disclosure, which means writing lean skills backed by references and examples. Finally, it is to record progress through every phase with TodoWrite.